During a large refactor, Claude Code handed parts of the work to several helper agents. Arjun now wants to see which helper made which API and tool calls, separate from the main conversation.

From Claude Code v2.1.310, OpenTelemetry events include `agent_id`, the identifier of the subagent that raised the event, such as `a3f2c1b4d5e6f7a80`. Events that carry it include a subagent's API and tool events, its `assistant_response` events, and `subagent_completed` for the finished subagent. Grouping events by this attribute gives Arjun one set per subagent; metrics never carry it.

The attribute is absent on main-session events and on in-process teammate events, so a missing value doesn't always mean the main session. When matching events to traces, Arjun should allow for two forms: the subagent's span `agent_id` is the same value, or adds a label after the leading `a`, as in `acompact-3f2c1b4d5e6f7a80`.